The `betas` option on `client.beta.files.list` supplies the header that a `scope_id` filter needs when listing the files of a Claude Managed Agents (beta) session. That header value is `managed-agents-2026-04-01`, and `client.beta.files` does not add it by itself. In the TypeScript SDK:

```ts
client.beta.files.list({ scope_id: session.id, betas: ["managed-agents-2026-04-01"] });
```

Raw HTTP requests carry it as a header:

```
anthropic-beta: managed-agents-2026-04-01
```

The `ant` CLI takes it as a flag:

```
ant beta:files list --scope-id <session_id> --beta managed-agents-2026-04-01
```